Dispatchers at a plumbing company query an assistant in bursts: many questions within a minute or two, then twenty quiet minutes between jobs. The developer finds that the long shared instructions are reused during bursts but processed in full after each lull.

The pattern follows from the lifetime of prompt caching on the Claude API, the feature that reuses a previously processed prompt prefix. A cache entry lasts 5 minutes by default. Every time the cached content is used, the entry is refreshed at no additional cost, which is why a busy stretch keeps it alive. A twenty-minute gap outlasts the default. When 5 minutes is too short, a 1-hour cache duration is available at additional cost: writing to the 1-hour cache is priced at 2 times the base input price, compared with 1.25 times for the 5-minute cache.